**Authentication choices in the Claude Code Amazon Bedrock wizard**

The Amazon Bedrock wizard in Claude Code, opened from the login prompt or with `/setup-bedrock`, asks how you authenticate to AWS and offers four choices:

* an AWS profile detected from your `~/.aws` directory
* an Amazon Bedrock API key
* an access key and secret
* credentials already in your environment

You choose one of these as part of following the wizard's prompts.